Bids stopped updating in a live-auction watcher the day its developer began checking socket connections. The auction house's host is on the allowed list, but every `wss://` connection to it is refused.

The agent's driver for the browser toolset (beta, Python and TypeScript SDKs) reuses Anthropic's example URL policy. Its `is_allowed()` function (TypeScript: `isAllowed()`) accepts only `http` and `https` URLs on listed hosts, plus `about:blank`. The Python version ends with this line:

```python
return parts.scheme in ("http", "https") and listed
```

It therefore refuses `ws://` and `wss://` URLs on any host. Change `ws://` to `http://` and `wss://` to `https://` before passing a WebSocket URL to it:

```python
if url.startswith("wss://"):
    url = "https://" + url[len("wss://"):]
elif url.startswith("ws://"):
    url = "http://" + url[len("ws://"):]
allowed = is_allowed(url)
```

Run this in a hook that sees WebSocket handshakes, since a Playwright `context.route("**/*", ...)` hook doesn't. The example policy isn't production grade.